A smart-home hub built in Java has a tool for nearly every device action, from dimming lamps to running sprinklers. The developer wrote a keyword filter that guesses which tools to offer Claude for each request, and she wants Claude to be able to look for tools itself.

Tool search on the Claude API is meant for that. In the Java SDK it is non-beta, so requests go through `client.messages()`. The regex-based search tool is the class `ToolSearchToolRegex20251119` from `com.anthropic.models.messages`, and it is added like any other tool, with its type set on the builder:

```java
.addTool(ToolSearchToolRegex20251119.builder()
    .type(ToolSearchToolRegex20251119.Type.TOOL_SEARCH_TOOL_REGEX_20251119)
    .build())
```

The type constant is nested in the same class, under `ToolSearchToolRegex20251119.Type`. The request builder is the non-beta `MessageCreateParams`.